`default_config` on the Claude Managed Agents prebuilt toolset (`agent_toolset_20260401`) is where the `auto` permission policy is set:

```yaml
type: agent_toolset_20260401
default_config:
  permission_policy: {type: auto}
```

With `auto`, the server sorts each tool call into one of three results. A call it judges safe is run, a high-risk call is denied, and a call it cannot judge is paused. Any tool that a person must review first should get `always_ask` instead.